**Briefing: the Security Guidance plugin**

Security Guidance is a plugin in the Claude plugin marketplace, listed at claude.com/marketplace/plugins/security-guidance. Its purpose is security review for code that Claude generates. The marketplace listing showed 241,800 installs.

**What it combines.** According to the listing, the plugin brings together three kinds of review:

- Pattern-based warnings on edits, raised when code being written matches a potentially unsafe pattern.
- A diff review on Stop, powered by an LLM (large language model). A diff is the set of changes made to the code.
- An agentic commit reviewer that catches injection, XSS, SSRF, hardcoded secrets, and 25+ other vulnerability classes. XSS stands for cross-site scripting, and SSRF stands for server-side request forgery.

**What the user has to do.** The listing says that Security Guidance runs automatically and that no commands are needed. It works as a pre-tool hook, meaning a check that fires before one of Claude's tools carries out its action. When Claude attempts to write code that contains a potentially unsafe pattern, the user sees a warning with specific remediation advice, and that warning appears before the edit proceeds.

**In one sentence.** Security Guidance reviews Claude-generated code on edits, on Stop and through a commit reviewer, and its edit warnings reach the user without any command being typed.